Claude Managed Agents is a beta feature whose beta header is `managed-agents-2026-04-01`. It has beta status on four platforms: the Claude API, Amazon Bedrock, Claude Platform on AWS, and Claude Models on Google Cloud (Anthropic managed). Amazon Bedrock differs from the standard material on starting sessions (agent instances within an environment): most of the usual code samples need changes there, and some parts of that guidance don't apply. Bedrock users should read Claude Managed Agents for Amazon Bedrock first.